**How Research works in the Claude apps**

Research is a feature of the paid Claude plans (Pro, Max, Team, Enterprise) in which Claude operates agentically, meaning that it decides for itself exactly what to investigate next. Claude conducts multiple searches, and these build on each other. It also explores different angles of the question automatically and works through open questions in a systematic way. Research runs in Claude on the web, Claude Desktop, and Claude Mobile, provided web search is on.